Sending a message to Claude through the Messages API with an API key depends on holding the right kind of key. A key meant for managing and reporting on an organization, known as an Admin API key, has no ability to call Claude. Of the two kinds that the Claude API offers, the one that works for Messages, Files, and Managed Agents is the Developer API key.